**Forum thread: "Four names my compiler can't resolve in the Anthropic Java SDK"**

**Question.** I'm writing Java against the Claude API. I can't work out the import for the client, there's no `Model` constant for Claude Opus 5.6, `GoogleCredentials` isn't anywhere under `com.anthropic`, and I'm guessing at a builder method's name. Should I write a reflection program that dumps everything?

**Accepted answer.** Skip the reflection program. Its first build is slow enough that many environments move it to the background, and you end up stuck polling for it. Each of your four problems has a shorter fix.

The client takes two imports, one for the type you declare and one for the class whose `fromEnv()` or `builder()` creates it:

```java
import com.anthropic.client.AnthropicClient;
import com.anthropic.client.okhttp.AnthropicOkHttpClient;
```

For the model, stop looking for a constant. The typed `Model.*` constants arrive later than the models themselves. `MessageCreateParams.builder()` has a `.model(String)` overload that takes any model id, so write `.model("claude-opus-5-6")`.

`GoogleCredentials`, which you meet when working with the SDK's cloud platform artifacts, isn't in an Anthropic package at all. Its package is `com.google.auth.oauth2`.

For the builder method, inspect the jar from the shell. The first command filters the jar's listing by a search term, and the second examines a class whose full name you supply:

```
jar tf <anthropic-java-core jar> | grep -i <term>
javap -classpath <jar> com.anthropic.models....
```

Both are fast enough for locating names. Write your code with what they show and compile it. Any member you still have wrong will come back as `cannot find symbol`, which points at the spot to fix.